A firmware developer is having Claude audit her smart-lock code. One large decoder looks reachable from a single unsolicited message before any login, yet the call chain cannot be followed all the way from the entry point. She wonders whether it will quietly drop out of sight.

The Early Reachability Audit, stage 2 of the attack-surface-analysis skill in the Claude Security plugin for Claude Code, tells Claude to pause and ask the user when a trace cannot be completed but the item would rank high on exposure and complexity. Both parts of that condition matter. A trace is the recorded path from a named entry point that proves reachability, and an item lacking one is excluded from all counts and listed separately as unproven. Because her decoder would sit near the top of the ranking, where pre-authentication 0-click paths go, Claude is told to bring it to her.